A support technician has two odd tickets. One developer's Claude Code session hangs at startup. Another's runs but seems to have lost the text fed to it, with no error shown. Both machines use a company start-up script that calls a credential helper which sometimes asks for a password.

One rule explains both. A launcher set through `CLAUDE_CODE_PROCESS_WRAPPER` (Claude Code v2.1.208 or later, ignored on Windows) must not read standard input. A command that reads it before the `exec` can wait for input that never arrives, leaving the session stuck. It can also swallow input intended for Claude Code, and the session may then proceed without it silently. Redirecting the helper's input from `/dev/null` avoids both:

```bash
#!/bin/sh
/opt/corp/helper < /dev/null
exec "$@"
```